Routing later turns to the fallback model is a cost measure for Claude conversations that have hit a refusal. The fallback model is the one that answered after the first model declined. Sending the rest of the conversation to it saves an attempt on the first model that is likely to be declined again. The trade-off is direct: those later turns no longer get the first model.